**Unified Claude and the home screen message box**

Unified Claude, the feature of Claude Desktop on third-party platforms (3P) that combines chats and agentic tasks in one **Claude** tab, removes a choice from the home screen. Users type into the message box without first picking a chat or a task, and every message sent from there starts a task, meaning a conversation in which Claude has more tools than in a chat. If the device doesn't have Claude's virtual machine, the user gets tasks without shell commands.